# Briefing: Three Best Practices for Zoom OAuth Scopes

The Zoom plugin for Claude is partner-built and published in Anthropic's knowledge-work-plugins repository on GitHub. Its OAuth scopes-architecture guide names three best practices for scopes, the permission strings that limit a Zoom token's API access: request the minimum scopes needed, use granular scopes for specific operations, and document required scopes in code.

**Minimum scopes.** An app should ask only for what it needs. The guide prefers a request like `meeting:read user:read` and advises against broad admin access like `meeting:write:admin user:write:admin recording:write:admin` when that access is not needed.

**Granular scopes for specific operations.** Zoom has two scope types. Classic scopes are broad, while the newer granular scopes follow the format `service:action:data_claim:access` and cover narrower permissions. The guide contrasts a pair:

```javascript
// ❌ Classic (broad)
scope: "meeting:write:admin" // Includes create, update, delete, settings, etc.

// ✅ Granular (specific)
scope: "meeting:write:meeting:admin" // Only create/update meetings
```

The classic form bundles creation, updates, deletion, settings and more, and the granular form stops at creating and updating meetings.

**Documented scopes.** A function that calls the Zoom API should state its required scope in a code comment. In the guide's illustration, `createMeeting(userId, meetingData)` creates a meeting for a user and carries the annotation "Required scope: meeting:write:admin (Classic) or meeting:write:meeting:admin (Granular)", which names both the classic and the granular option.